New, and used by one organization only: that describes the bucket to prepare, with one allowance, which is that an organization that already has a bucket may keep using it. Going without a bucket is not possible. It gets added with **Organization** selected at the top of the Claude Console's Data retention page (platform.claude.com/data-controls/retention). This customer-owned storage is what Enterprise Frontier Safeguards (beta) needs on Claude Models on Google Cloud (Anthropic managed).